`nextCursor` is an optional string in `ListResourceTemplatesResult`, the Model Context Protocol (MCP) 2026-07-28 result for `resources/templates/list`. It is an opaque token representing the pagination position after the last result returned. When the field is present, more results may be available, though its presence does not guarantee that they are.

```typescript
nextCursor?: string;
```